An API key or client secret pasted into a chat has touched the transcript, and for that reason it should be rotated. A user who pastes one while setting up the Claude for Manufacturing plugin is to be told this directly, along with the assurance that the value was not used for anything and the pointer that Claude's connector settings are where connector authentication takes place. The `onboarding` skill sets this response under its rule that credentials are never accepted in conversation.